**Q: Is there a way to pull a list of my Anthropic service accounts into Terraform?**

Yes. The Anthropic Terraform provider, installed from the source address `anthropics/anthropic`, includes a data source named `anthropic_service_accounts`. It returns service accounts in an attribute called `items`, which is a read-only list with one entry per account.

```hcl
data "anthropic_service_accounts" "all" {}

output "service_accounts" {
  value = data.anthropic_service_accounts.all.items
}
```

Because `items` is read-only, you reference it but never set it yourself. The provider is in public beta, and Anthropic warns that continued development may bring breaking changes that require updates to your configuration.